**What did paying frontier prices buy on deep research?**

We've shipped agents on Sonnet and Opus for a while. I'm after the cost multiples for Claude Fable 5.2 at top tested effort against both.

**Answer:** Anthropic's November 3, 2026, DeepResearch Bench II runs used a pre-release Claude Fable 5.2, with `high` as its highest effort setting. The comparison covers 44 tasks that every setting answered and the judge fully graded. Against Claude Sonnet 5.5 at `high`, Fable 5.2 at `high` cost about 4.3 times as much and scored 0.5 points more, with a 95% interval of -1.2 to 2.2 that includes zero. Against Claude Opus 5.5 at `medium`, it cost about 2.9 times as much and scored 1.9 points less (-3.6 to -0.2).